`Invalid API key · Fix external API key` in Claude Code calls for a few checks. Look for typos in the key, and confirm in the Console that it has not been revoked. If the key comes from an `apiKeyHelper` script, run that script directly and confirm that it prints a valid key on stdout. Run `/status` to see which credential source Claude Code is actually using. If you would rather use subscription authentication, unset `ANTHROPIC_API_KEY` and run `/login`.